A plumbing contractor copies the text of a supplier's billing email into a chat with Claude. The invoice PDF stays behind in his mailbox, and he assumes the bill can be processed in full anyway.

The inbox-manager skill in Anthropic's Small Business plugin calls working from text the owner pastes in "pasted mode." In that mode, it tells Claude to hand the receiving skill the full pasted text exactly as the owner gave it, and to say plainly that the attachment is not there. The skill's example reads:

```
Ferguson bill → ap-processor. I only have the pasted text, not the PDF, so
the line items will have to come from what's below or from the file itself.
```

Here `ap-processor` is the skill that extracts a bill's line items. The contractor learns that those items must come from his pasted text or from the file.